Practical leadership lessons on building and scaling sophisticated AI agents, combined with hands-on demos, made up a technical deep dive that leaders from Anthropic and Box gave together. The stated aim was to show viewers how to drive real-world impact with AI agents. That webinar can be watched on demand on claude.com under the title "AI agents in the Enterprise: Leadership lessons and demos from Box and Anthropic."